**Tunnel OAuth configuration**, the connector setting that stores OAuth URLs, must be off for split metadata (tunnel hostnames published in the OAuth documents) on a Claude Enterprise MCP tunnel. After publishing, the next step depends on the MCP server's connector:

- **None exists:** An Owner adds one with the setting off.
- **The setting is on:** An Owner removes the connector and adds it again with the setting off. Members have to connect again.
- **Any other connector:** Wait 5 minutes so that Claude reads the metadata again at the next sign-in.